**Does the `claude_code` preset disable subagents on Opus 5?**

No, nothing is disabled. When a Claude Agent SDK query uses the `claude_code` system prompt preset and the model is Claude Opus 5, Claude Code inserts one extra line into the system prompt it builds. That line tells Claude not to call the Agent tool, the tool that launches subagents, unless it's asked to. The Agent tool itself remains available, so a prompt that asks for a subagent can still get one.

Because the line is an instruction, it steers Claude rather than blocking anything. To bound a run, also set the subagent depth, concurrency and spend limits, which Claude Code enforces whatever Claude decides.